Two hosts matter when outbound connections from a self-hosted Claude Managed Agents server are limited and single sign-on is in use. One is the OpenID Connect issuer's own host, and the other is the host that its discovery document names as `jwks_uri`. Signing keys are fetched from both, so admit both. The first comes from `issuer_url` in the `auth.issuers` entry, a URL written exactly as the tokens' `iss` claim has it. To avoid contacting the issuer at all, point `jwks_file` at a JSON Web Key Set file, and the server reads the keys there.